**Does the Zoom plugin for Claude have anything on what order to do things in a Mac app built on Zoom's Video SDK?**

Yes. The Zoom plugin is a partner-built Claude plugin in Anthropic's knowledge-work-plugins GitHub repository, meant for planning, building and debugging Zoom integrations. Its video-sdk skill includes a page titled "macOS Lifecycle Workflow", stored at `partner-built/zoom-plugin/skills/video-sdk/macos/concepts/lifecycle-workflow.md`. That page lays out the order of steps for a Zoom Video SDK app on macOS in two forms: a flowchart of eight stages and a numbered operational sequence of six steps. Both run from obtaining a token at the start to releasing resources when the app leaves the session.